Tenants type "my radiator is cold" into an apartment building's help page and get nothing, because the relevant notice says "heating outage". The site's keyword search compares words only.

Semantic search with embeddings solves this kind of miss. An embedding is a vector representing a text's meaning. The notices and the question are each converted to embeddings, and a nearest neighbor search by distance in the embedding space finds the most relevant notice. Anthropic offers no embedding model, so the quickstart in Claude Platform's embeddings guide uses Voyage AI by MongoDB and embeds both sides with the same model, `voyage-4`. In Python:

```python
import numpy as np
import voyageai

vo = voyageai.Client()
documents = ["Heating outage on floors 2 to 4.", "Recycling is collected on Mondays."]
query = "my radiator is cold"

doc_embds = vo.embed(documents, model="voyage-4", input_type="document").embeddings
query_embd = vo.embed([query], model="voyage-4", input_type="query").embeddings[0]

print(documents[np.argmax(np.dot(doc_embds, query_embd))])
```